A skill ZIP file is the package used to upload a custom skill to Claude. Before zipping, give the skill folder the same name as the skill. The ZIP must then contain that folder as its root:

```
my-skill.zip
└── my-skill/
    ├── skill.md
    └── resources/
```

Two layouts are incorrect: files sitting directly in the ZIP root, and a skill folder nested inside a subfolder. Here skill.md is the skill's required core file. Skills need code execution enabled and are available on Free, Pro, Max, Ultra, Team and Enterprise plans.